After an adverse ruling, a retailer's litigation counsel moves a product case from `monitored` to `reserved`. It has never carried a reserve before, and she wonders who outside the legal department needs to hear about it. The `/matter-update` skill in Anthropic's litigation-legal plugin, published in the anthropics/claude-for-legal repository, covers this moment. When a matter's `materiality` field moves to `reserved` or `disclosed`, and the matter did not previously carry a reserve or disclosure, the skill tells Claude to flag the event as requiring finance / audit-committee notification. The flag follows the materiality thresholds kept in the plugin's configuration file:

```
~/.claude/plugins/config/claude-for-legal/litigation-legal/CLAUDE.md
```

Both conditions must hold: the new value is `reserved` or `disclosed`, and there was no earlier reserve or disclosure. Her case meets both, so the event gets flagged.